A purchasing clerk at a freight company is updating his list of software suppliers. Each row has a column for the part the supplier plays toward company data, and he is stuck on the row for Anthropic, whose Claude Enterprise plan the dispatch team uses every day.

The entry he needs is "Processor." For Claude for Work, which means the Team and Enterprise plans, Anthropic handles the data that the customer's Users submit in the role of Processor, acting on behalf of the customer. The freight company itself is the Controller, the party that keeps control of that data, under the Commercial Terms of Service. So the row reads: supplier Anthropic, product Claude for Work (Enterprise plan), role Processor. He should not copy that entry to a consumer plan such as Claude Free, Pro or Max, because those are treated separately.